**Q: I spend long stretches in Claude Code's plan mode with `opusplan`, and my costs seem a bit higher lately. Could automatic compaction have anything to do with it?**

It could. Claude Code 2.1.326 (November 16, 2026) changed automatic compaction in plan mode to use the model that is answering you. The release note's own example was Opus with `opusplan`: when Opus is the model replying to you in plan mode, Opus also performs the automatic compaction. The note warned that compaction can cost more as a result. The change was described for automatic compaction while in plan mode, so that is the case to look at. The `/cost` command starts with cost if you want to check a session.